**Code review question:** A teammate wrote a watchdog for Claude Managed Agents that checks session usage every few seconds and sends `user.interrupt` once cost passes our limit. Approve it?

**Reviewer's answer:** Ask for a session budget instead. Polling usage and interrupting from client code is the wrong tool for enforcing a spend limit. With a budget, the platform runs its own gate before each model request: it checks whether consumed list cost has reached the cap and pauses the thread if so. The session then goes idle with `stop_reason: budget_reached` rather than terminating. The budget amount is in cents ("500" is $5). To resume, update the budget to a value above the consumed list cost, or remove it with `"budget": null`.